**The copyright notice in the Claude Code documentation**

The copyright notice in the Claude Code documentation reads: "© Anthropic PBC. All rights reserved. Use is subject to applicable Anthropic Terms of Service." It names Anthropic PBC as the copyright holder, reserves all rights, and ties use to whichever Anthropic terms apply. For Claude Code, those are the Commercial Terms of Service for Team, Enterprise, and Claude API users, and the Consumer Terms of Service for Free, Pro, Max, and Ultra users.